`slab/` and `slab-manifest/` each hold objects that no lifecycle rule in the setup files deletes, in an Amazon S3 bucket used as customer-owned storage for Enterprise Frontier Safeguards (EFS, in beta). Under `slab-manifest/`, Anthropic's software never deletes anything either, so objects build up. Under `slab/`, Anthropic looks through each day's objects for ones to delete, but only for a limited number of days, and an object it hasn't deleted by then stays in the bucket.